**Three turns in, each with a thinking block. How far does the damage spread for different kinds of change?**

Only thinking that already follows the change becomes invalid. This is how the prefix check works on Claude models with preserved thinking, such as Claude Opus 5.6: each returned block is compared with the `system`, `tools`, and messages before it. For your conversation, when you send message 4:

| Change | Thinking 1 | Thinking 2 and 3 | New thinking 4 |
| --- | --- | --- | --- |
| Add an update at the end | valid | valid | valid |
| Edit turn 2's message | valid | invalid | valid |
| Change `system` or `tools` | invalid | invalid | valid |

Thinking located before the change stays valid, and so does the thinking Claude produces afterward.